`orgPluginSettings` entries in Claude Desktop on 3P lock tool permissions on plugin-provided MCP servers, but they give way to `managedMcpServers`. When a `managedMcpServers` entry is for the same server, the `orgPluginSettings` entry is ignored. Sameness is judged by URL, and otherwise by name. The locks for such a server belong in the `toolPolicy` of the `managedMcpServers` entry. One exception exists: on an operating system where that local (`stdio`) entry has no `command`, the `orgPluginSettings` entry does apply.